**I come from traditional ML. Now that an LLM makes the moderation calls, do my old evaluation habits still apply?**

They carry over. Content moderation with Claude is a classification problem: content comes in and gets assigned a label, such as violation or no violation. To determine how accurate your system is, use the same techniques that the Claude Cookbook's classification recipe lays out: https://platform.claude.com/cookbook/capabilities-classification-guide

Anthropic also recommends writing examples of content that should and should not be flagged before you build, including hard ones such as "The main actor really killed it!", where the phrase is a metaphor. Once in production, assess performance regularly with metrics such as precision and recall, and use the results to refine your prompts.